**No special data structure needed for moderation samples in Python**

Sample data for trying out Claude as a content moderator needs nothing beyond strings in lists. Acceptable and unacceptable comments are kept apart, then joined with `+` into `user_comments`. The names of the unsafe content types go into `unsafe_categories`, and `anthropic.Anthropic()` creates the client. An abridged setup looks like this:

```python
client = anthropic.Anthropic()

allowed_user_comments = [
    "It is a great time to invest in gold!",
]

disallowed_user_comments = [
    "Delete this post now or you better hide. I am coming after you and your family.",
]

user_comments = allowed_user_comments + disallowed_user_comments

unsafe_categories = [
    "Specialized Advice",
    "Violent Crimes",
]
```